Fresh and compliant business-to-business (B2B) data, delivered through what is called a "complete enrichment hub", is the claim that one Claude marketplace listing makes for its plugin. Both the freshness and the compliance are characterizations made by that listing about its own product. The plugin described this way is Vibe Prospecting, which lets users look up companies and professionals within a Claude chat.